**Enabling compaction on a Claude API request from C#**

To have the Claude API apply compaction to a conversation, a C# program uses the beta path, since the feature is in beta. Three pieces are involved. The beta flag string is `"compact-2026-01-12"`, set in `Betas`. The call goes to `client.Beta.Messages.Create` with parameter types from `Anthropic.Models.Beta.Messages`. The compaction instruction itself is a `BetaCompact20260112Edit` inside a `BetaContextManagementConfig`. Here `messages` holds the conversation so far:

```csharp
using Anthropic.Models.Beta.Messages;

BetaMessage resp = await client.Beta.Messages.Create(new MessageCreateParams
{
    Model = "claude-opus-5-6",
    MaxTokens = 16000,
    Messages = messages,
    Betas = ["compact-2026-01-12"],
    ContextManagement = new BetaContextManagementConfig { Edits = [new BetaCompact20260112Edit()] },
});
```